**Do I need jsonschema struct tags to define a tool in Go if I'm writing my own loop?**

No. Struct tags drive schema generation in the beta tool runner. In a manual tool loop with the Anthropic Go SDK (`github.com/anthropics/anthropic-sdk-go/v2`), where your code calls the Claude Messages API and executes tools itself, you describe the tool with `anthropic.ToolParam` and write the input properties as a plain map:

```go
addTool := anthropic.ToolParam{
    Name:        "add",
    Description: anthropic.String("Add two integers"),
    InputSchema: anthropic.ToolInputSchemaParam{
        Properties: map[string]any{
            "a": map[string]any{"type": "integer"},
            "b": map[string]any{"type": "integer"},
        },
    },
}
```

Each key in `Properties` is an argument name, and its value is that argument's schema. `Name` takes a bare string, while `Description` goes through `anthropic.String(...)`.